Before a long afternoon of thesis revisions, a doctoral student sees that her Claude usage is mostly spent but not yet exhausted. She has been deliberately running it down, believing that her free refill only works after Claude stops her.

She doesn't need to do that. A limit reset, the occasional offer that restores usage on eligible Claude plans, can be used before any limit has been reached. She can open Settings > Usage now, click "Reset for free" in the Limit resets section, and confirm with "Reset for free." The timing deserves some thought, because using a reset is permanent and there is no way to undo it. She should also look at which type is listed (five-hour, weekly or Fable), since that determines which usage is restored.